**Subagent context in a Claude Managed Agents coordinator setup**

A subagent in Claude Managed Agents (beta) is a specialist agent that a coordinator agent runs from its `multiagent` roster. Each one works in its own context. Whatever files or other material it reads remain there and do not land in the coordinator's context; the coordinator receives the report the subagent sends back. This makes a subagent a fit for high-volume reading, such as going through a large library of case studies to select two.